# Reply to a product lead evaluating EFS on Claude Platform on AWS

You asked four things about Enterprise Frontier Safeguards (EFS), Anthropic's beta offering, and how it stores data on Claude Platform on AWS. Here are my answers in the order you raised them.

First, you wanted to know where conversations end up. On this platform we bring our own storage and keep the data ourselves, under access policies and audit logging that we control. Anthropic deletes prompts and responses promptly once two things have happened: the relevant response has been generated, and the data has been written to our bucket.

Second, you hoped your analysts could read what users asked and what Claude said. They can, through Transcripts. A Transcript is a readable copy of a prompt and response. The bucket also receives Sealed Safety Data, which contains prompts and responses too, but that copy is encrypted in Anthropic's format and our team can't read it.

That bears on your third question, about model reasoning. Among the three data categories (Sealed Safety Data, Transcript, and Safety Correspondence), reasoning is named only as part of Sealed Safety Data. Please don't plan an analysis that expects to find it in a Transcript.

Fourth, on cost: Anthropic doesn't charge for customer-owned storage. Our cloud provider will bill us for storage, reads, writes, and key operations, with network transfer added where it applies.

As for timing, we choose a workspace's storage and key when we turn EFS on for that workspace, so I'd like both decisions made beforehand.